**Troubleshooting: badges and neutral cells in a hillclimb report**

These entries explain markers in `report.html`, which the hillclimb renderer builds from a `hillclimb/v2` `state.json`. Each marker comes from a field on a `Variant`, one version of the system being compared.

*A "WARNING N not scored" badge appears.* The variant has an `errors` object of the shape `{ total, by_class: { [cls]: number }, truncated }`. It counts failed attempts from `errors.jsonl` together with rows marked `status:truncated`. None of these enter the means, so look at `by_class` to see which kinds of failure were left out.

*A WARNING badge with a tooltip appears.* This is a separate marker, triggered by `suspicious: { note: string }` on the variant. Read the `note` in `state.json` for what was flagged.

*A "mixed" chip appears.* The variant's `model` field, a `string` or `string[]`, lists the distinct `row.model` values. More than one value produces the chip, meaning the variant's rows did not all come from a single model.

*A score moved but its cell is not tinted.* Heat-tinting is gated by the `.significant` flag inside the variant's `paired` field, shaped `{ [split]: { [metric_id]: PairedDelta } }`. A `PairedDelta` is the per-case difference against baseline with a confidence interval, and it is significant when that interval excludes zero. Differences within noise stay neutral. The underlying numbers remain in `paired` for audit.